Marcus, a freelance developer, is fitting some study between client calls. He has just finished the lesson "Some practical ways to get started" in the Claude Academy course "Building effective human-agent teams (beta)". With ten minutes until his next meeting, he wonders how many tests remain and whether anything marks the finish.

One assessment is left. The beta course ends with a single course quiz, shown as "Quiz 1 of 1" and listed at 4 minutes, so by the listed time it fits his gap. The quiz comes directly after the lesson he completed. After it, the next item in the course is the completion badge. Marcus can open "Course quiz", answer it, and move on to "Completion badge", which is shown as up next.